Reverting won't help if regular users lose access to your live Sign in with Claude app (beta) after a homepage edit. Say the homepage went from `example.com` to `app.example.com` and then back again: only test users can sign in, and that stays true until Anthropic gives its approval. The trigger is any addition, removal, or change of the homepage's hostname on the OAuth app, including a change as small as `www.` or a different subdomain.